A person who talks with Claude in chat and also collaborates with it on long-running tasks or shared workspaces may wonder whether two different Claudes are involved. The Claude Help Center answers that there is one, stating it in the words "Claude Cowork and chat are one Claude." Claude Cowork is the name for the collaborative side of that pairing.